**Which component is broken in an offline Claude Desktop install on Linux**

The offline Linux package of Claude Desktop on third-party (3P) carries two built-in components, and either can end up with a damaged file. With `disableAutoUpdates` set to `true`, the error text identifies which one. Damage to the Claude CLI binary produces a message starting with "Claude Code's files are missing or damaged". Damage to the VM workspace bundle produces "Failed to start Claude's workspace" and then a message starting with "Claude couldn't install a file from its own package".